**Does working in Japanese or Hindi need to be enabled?**

No activation step comes before sending Japanese, Hindi or other non-English text to Claude. Whether the request goes through the Messages API or runs in Managed Agents, the ability to work across languages is already active, because it is always on in both. Choosing a different Claude model does not remove it either, since every model has it. Anthropic calls this capability multilingual support.